**Testing a Claude Code hook script by hand**

To find out which exit code a hook script returns, run it outside Claude Code with sample JSON that describes a `Bash` call to `ls`:

```bash
echo '{"tool_name":"Bash","tool_input":{"command":"ls"}}' | ./my-hook.sh
echo $?
```

The second line prints the script's exit code. A non-zero value that you didn't intend is one explanation for a hook failure notice in the transcript, which can read `PreToolUse:Bash hook failed` or `PreToolUse:Bash hook error: ...`.